**Paying tokens for results, not for code**

How long a bundled program is has no bearing on Claude's context when the program is executed and not read, because the only tokens consumed are those of its output. Claude can call something like `python scripts/fill_form.py input.pdf fields.json output.pdf` through bash while the program's full text stays out of context. Agent Skills, which package instructions and code for Claude, get this efficiency from their utility scripts.